**What happens when Claude Code's plugin analytics fail to send**

A server error, a timeout or a rate limit from the event-logging ingest earns a batch of Claude Code plugin analytics exactly one more attempt. Two situations end with the rows discarded: the second attempt is still refused, or the session holds no first-party credential. To see what became of a batch, look in the debug log, where each result appears as a single line. This is the failure handling of Claude Code's built-in `telemetry` mod.